# The developer's role under agentic coding

How work is divided between a developer and an AI tool depends on the kind of tool. In the FAQ of its article on the key benefits of agentic coding, Anthropic says traditional AI coding tools look at immediate context and suggest a function or a snippet. The remaining work falls to the developer, who must integrate the code, test it and make sure it follows the project's conventions. An agentic coding tool takes on more. It understands the whole project, plans how to implement a change, and runs the complete workflow autonomously, delivering a tested and integrated feature that follows established patterns.

Autonomy in this sense does not remove the developer's authority over the files. Claude Code, Anthropic's agentic tool, requests approval before it makes any file change, and the article cites this when it says the developer maintains full control.

The article also assigns agents a role in upholding standards, calling them quality gatekeepers. Under that description, standards are met consistently whether or not a deadline is pressing and whatever the experience level of the individual developer. Anthropic claims that implementing agentic coding brings fewer production incidents, less accumulated technical debt, quicker debugging when something goes wrong, and codebases that are easier to maintain.

A further benefit on Anthropic's list concerns what a developer can attempt. The article calls it democratized access to complex development capabilities: with Claude as a thinking partner, tasks that demand deep expertise become achievable regardless of the developer's own specialization.